**Swapping a search tool for an ordering tool between turns**

A shopping assistant might offer product lookup early in a chat, then drop it and add an ordering tool once the user has chosen. Since July 24, 2026, that swap can happen between turns with the prompt cache intact, provided the model is Claude Opus 5, Claude Opus 4.8, Claude Mythos 5 or Claude Fable 5 and the request includes this header:

```
anthropic-beta: mid-conversation-tool-changes-2026-07-01
```

The capability, launched as a beta, is called mid-conversation tool changes.